**Q: I'm pretty new to Claude Code and keep seeing people mention "plugins." What are they, and are they just something I set up for myself?**

Claude Code plugins are extensions to Claude Code, Anthropic's agentic coding tool. A plugin can enhance it in four ways: custom slash commands, specialized agents, hooks (event handlers) and MCP servers.

They aren't limited to one person's setup. Plugins can be shared across projects and across teams, which gives everyone using them consistent tooling and workflows. If your team wants the same slash commands and agents available in several codebases, a plugin is a way to package and share them. Anthropic's official plugins documentation is at https://docs.claude.com/en/docs/claude-code/plugins.